**Claude Design: a timeline of changes**

**December 14, 2026.** The standalone site for Claude Design, Anthropic's product for building visuals from a description, closed on this date. Its address was claude.ai/design.

**The current arrangement.** Claude Design now works inside any conversation with Claude, including Claude Code and the Artifacts tab, with on-canvas editing and every other feature carried over. This integrated version has a revamped Design Systems feature, managed in Settings > Design Systems. An existing design system (the components, fonts, colors, or brand guidelines Claude builds with) is brought over by moving it from the Artifacts page in Claude and then choosing "Finish setting up." Claude reorganizes the files so they can be previewed and edited, and this can't be undone. Each design system becomes an artifact that Claude can use in any conversation, Claude Code included. Four products are on by default at this stage: Claude Design, Claude Slides, Claude Docs, and Claude Data.

**January 6, 2027.** Claude Sheets, Claude Whiteboards, and Claude Motion will be on by default starting on this date. Admins can turn them on sooner or keep them off.

**Undated.** Claude Tag support for Claude Design is described as coming soon.

**Organizations outside these defaults.** Nothing turns on by default, and some types aren't available, for organizations that are HIPAA-enabled, have organization-wide zero data retention (ZDR), or use customer-managed encryption keys (CMEK). Separately, organizations with K-12 terms or a hybrid deployment can't get Claude Whiteboards.